**Why a PATH fix doesn't reach Claude Code in VS Code**

A Windows user may add the `claude` directory to PATH and still see `Could not locate the Claude CLI on PATH` in VS Code. There are two reasons this happens. The extension never executes the PowerShell profile, so edits made only there are invisible to it. It also reads the PATH value VS Code captured when it started, so later changes wait for a restart. The fix is to define the entry as a user or system environment variable and then restart VS Code.